**Reference card: beta headers around Claude Managed Agents dreams**

Beta headers open up experimental features and new model capabilities before they join the standard API. Dreams rely on them: the feature, which has Claude reorganize an agent's memory store using past session transcripts, is a research preview for select models, offered on the Claude API through the Managed Agents API.

Two headers are listed as required for the feature, `managed-agents-2026-04-01` and `dreaming-2026-04-21`. A third comes into play when the application reads or manages memory stores.

| Kind of call | Example task | Beta header |
| --- | --- | --- |
| Dream endpoints | Create, retrieve, list, cancel or archive a dream | `dreaming-2026-04-21` |
| Session calls | Start a session that uses the rebuilt store | `managed-agents-2026-04-01` |
| Memory store calls | Review or delete the output store | `agent-memory-2026-07-22` |

Three points are worth remembering when reading the table.

1. The general Managed Agents header is not a pass to everything under that product. A request to a dream endpoint that carries only `managed-agents-2026-04-01` does not get access to dreams, because those endpoints need `dreaming-2026-04-21`.
2. The header follows the resource being called. A dream's output is an ordinary memory store, so inspecting it is a memory store call and uses `agent-memory-2026-07-22`, even though a dream produced it.
3. The SDK picks the correct header for every call. The mapping above matters most to people who write the HTTP requests themselves.